**Has any MCP feature been removed under the deprecation policy?**

At revision 2026-07-28 of the Model Context Protocol (MCP) specification, the number of features removed under the feature lifecycle and deprecation policy (SEP-2596) is zero. Once a removal does take place, a changelog entry records it, and the feature's row leaves the list of Deprecated features. That row, carrying a link to the changelog entry, then appears in the Removed section of the Deprecated Features registry.